**Code review: file resources for a Claude Managed Agents session**

A pull request builds the `resources` array for a Claude Managed Agents (beta) session on the Claude API, using the Python SDK. Each entry mounts a file, previously uploaded through the Files API, into the session's sandbox.

```python
resources = [
    {"type": "file", "file_id": "file_abc123", "mount_path": "data.csv"},
    {"type": "file", "file_id": "file_def456", "mount_path": "/config.json"},
    {"type": "file", "file_id": "file_ghi789", "mount_path": "/inputs/sample.bin"},
]
```

**First entry: change requested.** The value `data.csv` is a relative path. A `mount_path` should be absolute and begin with `/`, so please write `/data.csv`, matching the style of the other two entries.

**Second entry: approved.** The path starts with a slash, and JSON is an ordinary data format for the agent.

**Third entry: approved, with an answer to the author's question.** The description asked whether `.bin` has to be removed because it doesn't appear among familiar extensions like `.csv` or `.py`. It can stay. An agent in Claude Managed Agents can work with any file type, and the extensions usually named are illustrations, not a list of permitted formats. Binary files are a supported input, and the agent can process them with appropriate tools.

**Note for the planned ports.** The author mentioned that a Go service and a Java service will build the same array. The field name changes with the SDK:

| SDK | Field name |
|---|---|
| Python | `mount_path` |
| Java, PHP | `mountPath` |
| C#, Go | `MountPath` |

The Go version should therefore set `MountPath`, inside an array called `Resources`, and the Java version should set `mountPath`. Both ports should keep the leading slash in each path.